File access alone is enough to run the core features of Anthropic's product-legal plugin. When a feature needs a connector that the user has not set up, it drops back gracefully to a manual way of working rather than failing silently. The optional connectors are Slack, document storage through Google Drive or SharePoint, and a launch tracker such as Jira, Linear or Asana, as laid out in the plugin's `cold-start-interview` skill in anthropics/claude-for-legal.